**My disk is filling with directories left by subagents. I have both worktree hooks set up in Claude Code, so why isn't my remove hook clearing them?**

Claude Code doesn't run `WorktreeRemove` in that case. Your `WorktreeCreate` hook does run when a subagent uses `isolation: "worktree"` or when a workflow gives an agent its own worktree. Once that subagent or workflow agent finishes, though, Claude Code keeps the directory your hook made and never calls the `WorktreeRemove` hook for it.

Nothing is wrong with your configuration. Cleanup of these particular worktrees is left to you, so delete them yourself after the work in them is done.